Mei is wiring up two Zoom projects at once: one that embeds ordinary meetings and one that builds a custom video experience. For each she wants official example code that produces the signed token, and she is unsure whether one example serves both.

Zoom keeps a separate sample for each SDK. `meetingsdk-auth-endpoint-sample` generates JWT (JSON Web Token) signatures for the Meeting SDK, and `videosdk-auth-endpoint-sample` generates JWT signatures for the Video SDK. Mei's meeting-embedding project therefore pairs with https://github.com/zoom/meetingsdk-auth-endpoint-sample, and her custom video project pairs with https://github.com/zoom/videosdk-auth-endpoint-sample.

The Zoom plugin for Claude, found at `partner-built/zoom-plugin` in Anthropic's `knowledge-work-plugins` repository, lists both in its curated file of official Zoom samples, each under its own SDK heading.